# How Claude for Manufacturing separates dashboard data from the dashboard page

A live dashboard in the Claude for Manufacturing plugin is an artifact with two parts: a database of history and an HTML page. The plugin's rules keep the two apart at viewing time.

The history sits in the artifact's own database, with one record for each production day or each NCR (nonconformance report). Two collections hold these records, each with its own key pattern and contract file:

| Collection | Key pattern | Contract |
|---|---|---|
| `pulse_days` | `<site>_<YYYY-MM-DD>` | `contracts/pulse-day-record.md` |
| `ncrs` | `<site>_<ncr_ref>` | `contracts/quality-register-record.md` |

Each write is a `set` by key. Repeating a run replaces the record under that key and never produces a duplicate, which is what makes the morning pulse idempotent.

The database is requested once. The call that creates the dashboard declares:

```
capabilities: {db: {}}
```

Updates leave `capabilities` out, and the page retains what it was given. The purpose of the `db` declaration is storage: it gives the records a place to live, and it is not a channel for the page to read them.

Reading is the skill's job. The skill fetches the records, calculates every figure in code, and bakes the resulting numbers into the HTML before publishing. When someone opens the page, no database call happens. Three consequences follow from this static design. The page opens without a consent prompt. It works for anyone the user later shares it with. And the figures block, the page's list of the computations behind its numbers, still accounts for every number shown.